**Is there a Claude plugin for working with ngrok?**

Yes. Ngrok Agent Skills is a plugin listed in the Claude marketplace at claude.com/marketplace/plugins/ngrok-agent-skills, and the listing page has an "Add to Claude" button for adding it. The listing sums up the plugin's purpose in one line: "Expose local services, route and secure traffic, receive webhooks, and more." The plugin is made up of six skills, each covering one area of ngrok work, such as starting a tunnel to a local service, getting authenticated, or taking in webhooks from an outside provider.